**We pause our Compliance API export over the weekend and resume with the saved `page` token. Any problem doing that for local sessions?**

Yes, on both local session endpoints. Think in terms of a walk, which is one pass through the pages.

On the local session messages endpoint, a walk's `page` tokens expire 24 hours after its first page. Finish or resume inside that window, or else restart without the `page` parameter.

The local session list behaves differently: it still accepts an older `page` token, but re-evaluates it against the current retention boundary, which can skip sessions. Acceptance of the token therefore doesn't guarantee a complete result, so finish list walks within 24 hours as well.